**One-call drags and custom drags in browser use**

Press here, move there, release: when a drag is that simple, the Claude API's browser use tool (`browser_toolset_20260801`) handles it with a single member, `left_click_drag`, which starts at `from` and ends at `target`. A drag that needs the press and the release as separate steps is built differently. Claude holds the left button at one coordinate using `left_mouse_down`, then releases it at a coordinate using `left_mouse_up`. Every position in these calls is a `CoordinateTarget`, meaning a coordinate rather than a referenced element, and your application's executor performs the movement.